**A 404 in the cleanup script**

A city bike-path mapping project runs self-hosted Claude Managed Agents. After stopping two suspect sandboxes, its administrator wants the workers' tokens for those sessions to stop working too.

The way to end a worker's token for a session is to force-stop the session's work item, which is its entry in the environment's queue. This takes an administrator. With the Python SDK, the call uses the IDs of the session and its environment:

```python
client = Anthropic()

work = client.beta.environments.work.stop(
    "sesn_local_011CZkZAtmR3yMPDzynEDxu7",
    environment_id="env_local_01595EKxaaTTGwwY3kyXdtbs",
    force=True,
)
print(work.state)
```

For the first session, she checks that the printed state is `stopped`. For the second, the call fails with a `404` error, which is what a deleted session gets; a colleague had already deleted that one. In both cases she still has to revoke and replace each credential that the sandbox could read.